**The `_meta` fields on MCP client requests**

`_meta` is the object inside `params` where a Model Context Protocol (MCP) client, in protocol version 2026-07-28, describes itself on each request. Every client request carries `io.modelcontextprotocol/protocolVersion` and `io.modelcontextprotocol/clientCapabilities` there. The third field, `io.modelcontextprotocol/clientInfo`, is normally present as well. With these fields the server can identify the client without relying on connection state.

```json
"_meta": {
  "io.modelcontextprotocol/protocolVersion": "2026-07-28",
  "io.modelcontextprotocol/clientInfo": {
    "name": "example-client",
    "version": "1.0.0"
  },
  "io.modelcontextprotocol/clientCapabilities": {
    "elicitation": {}
  }
}
```